**My score went up, but I can't say why**

*After several rounds of edits to my Claude-powered app, the eval score improved. I didn't write anything down and can't tell which edit helped. Does that matter if the number is higher?*

It does. Hill-climbing, the practice of improving an app in rounds against a fixed eval, depends on two habits you skipped: knowing which change produced which effect, and keeping a clean record of what was tried. From here on, note each change you make along with the eval result that followed it, including the attempts that did nothing. The `/claude-api hillclimb` workflow counts both habits among the few things it insists on, next to reading transcripts and not tuning on the cases you score on.